# Troubleshooting: Claude Science isn't using my API key

**Symptom:** A Claude Science plugin in Claude looks things up on a site that takes an API key, and Claude isn't using yours.

**Check 1: Has a key been saved?** If Claude needs a key and none is saved, look beneath its reply. A card there lets you add one. On Team and Enterprise plans, saving keys depends on an Owner first turning on **API keys for plugins** in **Organization settings > Capabilities** and allowing the site there if it's waiting.

**Check 2: Where does the code run?** Saved keys go to code running in the cloud. If the code runs on your own compute, meaning a server, lab machine, or cluster that you connected, it doesn't get the key.

**Check 3: Which chat are you in?** Claude uses the key in your own chats that aren't shared. A shared chat falls outside that scope. Code in the new version of projects (beta) doesn't get the key either.

**Check 4: Is the site in your allowed websites?** Open **Settings > Capabilities** and look at your allowed websites. If the site appears there, remove it so that Claude can use the key. Members on Team and Enterprise plans ask an Owner to remove the entry.

**Side effect of check 4:** Once the site is off the allowed websites list, code outside your plugins may lose access to it. Consider whether any of your other code reaches that site before you remove the entry.